Making prompt engineering best practices easier to apply, and helping developers build more reliable AI applications, were the goals Anthropic gave for an update announced on October 14, 2024. With that update, developers could have their prompts improved by Claude and could manage prompt examples without leaving Anthropic's developer console. That tool is called the Anthropic Console.